Claude Managed Agents runs agents in Anthropic's managed infrastructure. The Claude Agent SDK is for building agents that run in a process you operate. Claude Code, the third of Anthropic's higher-level options, is an agentic coding tool to which coding tasks can be delegated. All three provide the agent loop, tool execution, and runtime.